**Validate Plugin Marketplace Archive** (`POST /v1/organizations/plugin_marketplaces/validate_archive`) is an endpoint of the Claude Plugins API, which only Claude Enterprise organizations without HIPAA readiness enabled can use. It takes a plugin marketplace, uploaded as a `.zip` of the marketplace directory, and checks whether it would synchronize into claude.ai. The marketplace is neither connected nor stored. Here `ANTHROPIC_API_KEY` holds an Admin API key:

```bash
curl https://api.anthropic.com/v1/organizations/plugin_marketplaces/validate_archive \
    -H 'Content-Type: multipart/form-data' \
    -H 'anthropic-version: 2026-10-21' \
    -H "Authorization: Bearer $ANTHROPIC_API_KEY" \
    -F 'archive=@/path/to/archive'
```